A documentary producer hears that a programming assistant from Anthropic might help with research and notes, and she is skeptical. She wants to know whether its makers have ever used it for anything besides software.

Anthropic says it has. Claude Code is an agentic coding solution that Anthropic originally built to support developer productivity at Anthropic. In its September 29, 2025 article "Building agents with the Claude Agent SDK," the company wrote that over the preceding several months Claude Code had become "far more than a coding tool." Anthropic reported using it for deep research, video creation and note-taking, among many other non-coding applications. The article added that Claude Code had begun to power almost all of Anthropic's major agent loops. These are Anthropic's statements about its own internal use as of that date.